**Telling cache writes from cache reads**

With prompt caching on the Claude API, tokens ahead of the cache breakpoint (the position that ends the cached part of the prompt) fall into two groups. Some were stored earlier and are simply retrieved for this request. Others are being stored right now as part of a new cache entry. The response's `usage` reports each group separately: retrieved tokens appear as `cache_read_input_tokens`, and newly written tokens appear as `cache_creation_input_tokens`.